`503` from the Claude Tag API (beta, Claude Enterprise only) leaves open whether your change was stored. For a setup request, it has no error code and the channel might already be set up. For adding a credential or domain entry, a resend returns `credential_already_exists` or `domain_already_exists` if the first attempt was stored. For a `DELETE`, a `404` on the resend means the resource is already gone, though for a credential you should first check that its ID didn't change.